**Wording of the over-reading fix for Claude Opus 5.6**

The prompt for keeping research focused has four sentences:

```text
Keep each tool output small. Use narrow search terms and print only the few lines or the one section you need. Widen only if the first look misses. The reader sees only your final answer, not your research, so anything you found and left out is lost to them.
```

The first three restrain how much Claude Opus 5.6 reads through search or document tools. The last reminds the model that findings must appear in the final answer to reach the reader. It belongs at the start of the system prompt in non-coding research, and it isn't recommended for coding.